A codeless `403` from the Claude Tag API (beta, Claude Enterprise only) has two causes to check. One is a request sent from a Claude sandbox with restricted network access, which you fix by sending it from outside the sandbox. The other is an organization that uses a customer-managed encryption key (CMEK). Under CMEK, any request for a Claude Tag Bundle's repositories, plugins, credentials or domain entries can return `403`, reads included. Your Anthropic account team can tell you which restrictions on Bundle changes apply.